Nothing happens to a Claude account because its owner chose to open a helpline or safety plan link, and nothing happens if they chose not to. A user who finds the offer irrelevant is free to close it. That freedom applies to the crisis support banner in Claude, which Anthropic would rather show when support isn't needed than miss a chance to help someone who could use it.